Claude Duet is Anthropic's app where Claude works as a proactive agent, and it can use Claude Marketplace connectors and plugins for several business tasks. It can draft a job posting and, once the user edits and approves it, post it to LinkedIn. It can help prepare agreements and send them for review and signature through Docusign. Claude Duet can also draft follow-up emails using the contact and deal history in HubSpot, and turn a product launch into a social campaign in Canva.